A command-line calculator assistant needs to write its own log line around every function that Claude asks it to run. The developer, working in Go, wants full control of the back-and-forth and needs a skeleton to start from.

Custom logging is a case for a manual tool loop on the Claude Messages API, in which the program sends requests, executes tools and returns results itself. With the Anthropic Go SDK, it creates a client, seeds the history with the user's question, and calls the API inside a `for` loop:

```go
client := anthropic.NewClient()
messages := []anthropic.MessageParam{
    anthropic.NewUserMessage(anthropic.NewTextBlock("What is 2 + 3?")),
}

for {
    resp, err := client.Messages.New(context.Background(), anthropic.MessageNewParams{
        Model:     "claude-opus-5-6",
        MaxTokens: 16000,
        Messages:  messages,
        Tools:     tools, // []anthropic.ToolUnionParam
    })
    if err != nil {
        log.Fatal(err)
    }
    messages = append(messages, resp.ToParam())
    if resp.StopReason != anthropic.StopReasonToolUse {
        break
    }
    // run tools, log, append results
}
```

Both the growing history and the tool list go out on every request.